Suppose an existing Java service built with Maven is about to gain its first call to Claude. Before any client code compiles, the build has to pull in Anthropic's Java SDK for the Claude API. One dependency entry does that. Its version is `3.24.0`, its group is `com.anthropic`, and the artifact that it names is `anthropic-java`:

```xml
<dependency>
    <groupId>com.anthropic</groupId>
    <artifactId>anthropic-java</artifactId>
    <version>3.24.0</version>
</dependency>
```